**/pinecone:help**

`/pinecone:help` is a slash command in the Pinecone plugin for Claude Code, the plugin that integrates the Pinecone vector database into the Claude Code workflow. It provides setup guidance and troubleshooting. The plugin's other described commands are `/pinecone:quickstart`, for AGENTS.md files and a Python tutorial, and `/pinecone:query`, for interactive index search.

```
/pinecone:help
```